**Q: Checking before I launch a big batch: nf-core/atacseq doesn't keep mitochondrial reads unless I ask it to, correct?**

Correct. The bio-research plugin's reference for nf-core/atacseq 2.1.2 lists `--keep_mito`, the parameter for keeping mitochondrial reads, with a default of false. A related parameter, `--mito_name`, holds the name of the mitochondrial chromosome and defaults to chrM.

The same parameter table has one more default to review before a large run. `--min_reps_consensus` sets the minimum number of replicates for consensus peaks, which are the peaks merged across replicates into `consensus_peaks.bed`. Its default is 1.